The tunnel client's `doctor` command tests the connection of a Claude Enterprise MCP tunnel. On Helm, run it when the tunnel client never connects, replacing `<pod>` with a pod that isn't Ready:

```bash
kubectl -n mcp-tunnel exec <pod> -c tunnel-client -- \
  /tunnel-client doctor --config /etc/tunnel-client/config/tunnel-client-config.yaml
```

Then fix the check that fails. A pod whose status isn't `Running` is handled as a stalled rollout instead. Use your install name in place of `mcp-tunnel` if it differs. For research preview tunnels, this applies on release 3.0.0 or later.